The administrator of a research organisation's account wonders who looks at the team's protein design sessions, and what happens if a project drifts from the work that was originally declared.

The Binder Gauntlet guide, in Anthropic's anthropics/life-sciences repository, describes oversight for the grant program in which the skill runs. Automated systems screen usage. People at Anthropic review flagged activity only, in rare circumstances.

Anthropic also monitors usage against the organisation's declared scope, and the guide says the use case that the organisation declared and had approved decides whether work is in scope. If something looks out of scope, Anthropic notifies the admin and gives one week to respond in one of three ways: explain, narrow the scope or dispute it. The administrator is thus the person who would receive the notice that opens that week.